A chess coaching app routes lessons between Claude Opus 5 and Claude Fable 5.2 depending on load, sometimes in the middle of analyzing a game. The developer fears that a switch will crash the lesson or charge for reasoning that the other model can't use.

Neither happens, but direction matters for the `thinking` blocks that hold earlier reasoning. From `claude-opus-5` to `claude-fable-5-2`, nothing is lost, because Claude Fable 5.2 reads Claude Opus 5's blocks.

Going the other way, Claude Opus 5 can't read blocks written by Claude Fable 5.2. The API drops them before the model receives the conversation, the request succeeds, and the dropped blocks aren't billed. The cost is in continuity: Claude Opus 5 handles the turns after the switch without Claude Fable 5.2's reasoning about the position. No error signals this, so the router has to account for it.